**Why a host lost its Claude Code sign-in and plugin secrets**

A host that ends up signed out of Claude Code, with its saved plugin secrets gone, may have been affected by something done in a container. Since version 2.1.348 of December 15, 2026 changed the behavior, both results followed from one action: signing out in a container that has `.credentials.json` mounted. Container users with that mount should expect a sign-out to reach the host as well.